The "Course quiz" is the only quiz in Claude Academy's "Claude Code in action" course, where it is labeled "Quiz 1 of 1". Its listed length is 3 minutes. The lesson just before it is "Plugins", the final lesson of the "Verify and share" section, and the item just after it is the completion badge.